"Offer to fix, not just flag" is a rule for reporting the results of an eval health audit, the soundness check on a test suite for Claude models, prompts or configurations. It applies where a finding needs only a small change. Examples are adding a `status` field, pinning a seed, normalising before comparing, randomising A/B, and re-drawing the train/test split. In those cases the auditor goes beyond pointing out the problem and makes the change.